Amara is cleaning up after a finished pilot project at an architecture firm. One old Claude setup should be removed outright, and for another she needs to make sure that colleagues stop starting new work on it.

Each setup is an environment in the Claude API beta reference, and there are two separate operations, both taking the environment's ID in the path:

```
DELETE /v1/environments/{environment_id}
POST   /v1/environments/{environment_id}/archive
```

Delete Environment deletes an environment by ID and returns a confirmation of the deletion, which Amara can check in the response. Archive Environment archives an environment by ID, and archived environments cannot be used to create new sessions. She sends the `DELETE` request for the setup that should go. For the other she sends the `POST` request to `/archive`, which blocks any new session from being created with it.